An engineering manager wants her team to hand Claude bug fixes from Slack. She is running setup as Owner of the Claude organization, but she isn't an owner of the company's GitHub organization.

Claude Tag, which is Claude working in Slack channels on Team and Enterprise plans, reaches GitHub through the Claude GitHub App. A team planning to give Claude code work should connect it. Only an owner of the GitHub organization can install the app, so she needs that person's help.

After workspace pairing, setup shows a **Connect GitHub** step if the organization hasn't installed the app yet. She can click **Skip** and connect later. Connecting has two parts: link the GitHub organization, which installs the app, and then grant repositories.